**Design note: autonomy, review and repetition in unified Claude**

Unified Claude is the Claude Enterprise experience that joins chat and Cowork, so a single conversation can produce either a quick answer or a completed task. This note describes where Claude acts alone and where the user and the organization keep control.

**The workspace boundary.** Claude has a cloud workspace in which it handles files and code. The default is that Claude works there on its own and asks before most actions outside it. The word "most" matters, since the default does not promise a prompt for every outside action. Whether a user can change the default is up to the organization.

**Review.** Finished work comes back to the person who asked for it, who reviews it before using or sharing it. A finance analyst who receives a variance memo reads it first and can request edits in the same conversation.

**Repetition.** After a result looks right, the user can ask Claude to run that same task on a schedule. This option is available only when the organization has turned on scheduled tasks for that user.

**Existing schedules.** Most scheduled tasks created before the move to unified Claude keep running unchanged. A scheduled task that uses files or tools on the user's computer is different, because it needs that computer on and the Claude desktop app open. A recurring memo built from a spreadsheet stored on the analyst's laptop falls into this group.

**Availability.** Organizations using zero data retention for Claude Code, the HIPAA-ready configuration, or customer-managed encryption keys can't get unified Claude yet.